To stay signed in to Claude Code and keep its settings after a dev container is rebuilt, both the `~/.claude` directory and the `.claude.json` file must end up on a named volume. Two `devcontainer.json` entries accomplish this: a volume mount targeting `~/.claude`, and a variable with that identical path, `CLAUDE_CONFIG_DIR`, which places `.claude.json` in the volume.

```json
"mounts": [
  "source=claude-code-config,target=/home/node/.claude,type=volume"
],
"containerEnv": {
  "CLAUDE_CONFIG_DIR": "/home/node/.claude"
}
```

The paths shown assume a `remoteUser` of `node`; another user's home directory goes in place of `/home/node`. An existing `containerEnv` object should be extended with the variable, not duplicated.